**Wrong arithmetic on Claude Sonnet 5.6 with a trailing system message**

*Odd one: on Claude Sonnet 5.6, a user asks for just the number from a calculation, I append a system message with reference text after the question, and sometimes the answer is wrong. Could ordering matter?*

It can. This is a known limitation of mid-conversation system messages, the `role: "system"` entries you append to `messages` in the Messages API. On Claude Sonnet 5.6, if a question requests only the result of a calculation, a system message with instructions or reference text placed immediately after that question can produce an incorrect answer. The recommended arrangement drops the trailing system message for this case. Take the instructions or reference text and place it ahead of the question, inside the same user message.